A volunteer who handles the technology for a community theatre is writing a short setup note for the other committee members. He wants to list, by name and address, the outside service that their new AI memory will talk to, so that anyone reading the note knows where the assistant is reaching.

The Dazzer plugin in the Claude plugin marketplace lists one connection under what it includes. The connection is named Dazzer, and it connects to graph.dazzer.io. That is the address for his note. The plugin's listing explains that it connects the AI to Dazzer, a memory that a person and their team's AI tools read from and save to, and that the user signs in there with a Dazzer account. Alongside that connection, the plugin ships Dazzer's rules for using the memory as skills.